**Q: After years of juggling brokerage paperwork, I'm curious how the Turbooffice plugin deals with things like addenda and repair requests. Am I right that there's a skill for the miscellaneous forms?**

Yes, the `forms` skill fills that role. Within the Turbooffice plugin for Claude, it handles a form from the brokerage's library in TurboOffice when no other skill in the plugin composes that form. Examples include a disclosure, an addendum, a repair request, a touring agreement or an agency agreement, and the brokerage's own form. Sending paper out for signatures is an action that waits for your approval.